**I've been burned by surprise subscriptions before. Will Claude warn me what a Zapier setup costs before it goes ahead?**

It is instructed to. The build-connector skill in Anthropic's Small Business plugin tells Claude to say the Zapier cost out loud before building, for example the expected daily task volume and the pricing tier that volume falls in. The skill's sample wording reads:

```
This works through Zapier. Roughly 40 tasks a day at your volume, which is
their USD 30 tier. Fine if that's worth it — worth knowing before we build.
```

Those figures are an illustration. The skill's reasoning is that an owner who discovers a USD 70 monthly Zapier bill they didn't expect blames the integration, and is not wrong to.